`claude-opus-5-6`, used as an advisor in Claude Managed Agents (beta), returns redacted results. Every client surface shows `[{"type": "redacted"}]` in place of the guidance, while the agent reads the complete advice server-side. This follows the advisor model's policy, and a plaintext advisor such as Claude Opus 4.8 makes the advice readable on the event stream. Switching isn't always an option, because some agent models pair only with redacted-result advisors. The advisor's thinking is never surfaced with either kind. Amazon Bedrock offers no advisor models.